**Which setups get Claude Code's security default automatically**

Three situations lead the Claude Code CLI, wherever hooks modules load, to put the organization security plugin ahead of the plugins a person installs: a machine that has managed settings or a `managed-mcp.json`, a Team or Enterprise organization, and a session with the HIPAA mod turned on. The plugin goes first in the prepend tier, which sits above the user tier; with the HIPAA mod on, it goes directly behind that mod. Managed settings that define `prependPlugins` override this automatic placement. The plugin in question is the built-in mod `sec-default`.